On a laptop at a theater-booking company sits `marketplace.zip`, a packed folder of plugins that has not been pushed anywhere, and its author wants a quick verdict before connecting anything to Claude Enterprise. The Python SDK sends the file to the Plugins API's `validate_archive` endpoint, using an Enterprise Admin API key with `read:plugins` or `write:plugins`:

```python
import anthropic

client = anthropic.Anthropic()

with open("marketplace.zip", "rb") as archive:
    report = client.organization.plugin_marketplaces.validate_archive(archive=archive)

print(f"valid: {str(report.valid).lower()}")
print(f"total_plugin_count: {report.total_plugin_count}")
```

`report.total_plugin_count` tells how many plugins `marketplace.json` declares, and it is `0` when that file could not be read. On the wire, the request is `multipart/form-data` with exactly one part, named `archive`, sent as a file part with a file name. Extra form fields, such as a label or a comment, are not accepted.